AgentControl is the skill group in the LaunchDarkly plugin for Claude that works on configs for a user's agents. With these skills, Claude creates and updates the configs and tries different models and prompts as variations. It also attaches tools for function calling and targets variations to the right users. The plugin's other skill group, CodeControl, handles feature flags.